Twenty-seven browser actions become available to Claude by default from just one line of tool configuration in a Claude API request, and four additional ones appear once optional members are enabled. Each action, such as `screenshot`, `left_click`, `read_page`, or `navigate`, is a member tool of a client toolset that Anthropic defines. That toolset is the browser use tool, and its entry in the `tools` array has the type `browser_toolset_20260801`.

```json
{ "type": "browser_toolset_20260801" }
```